AI Video Enhancer Studio is a plugin listed in the Claude marketplace. It lets an AI agent use the AI Video Enhancer Studio software on a user's Windows PC. The listing names four operations on videos: upscaling, stabilizing, denoising and frame-rate conversion. That work is done on an NVIDIA RTX GPU, the graphics processor that the listing specifies. The plugin and the Windows software that it reaches share the same name.